**Q: For Ruby with Entra ID against Claude in Microsoft Foundry, how does the client get tokens? And while I'm here, what's the PHP install for a sibling project?**

In Ruby, start by adding the gem:

```bash
bundle add anthropic
```

For Microsoft Entra ID authentication, you pass the Ruby client a token provider. The provider that Anthropic documents gets its tokens from the Azure CLI, so the Azure CLI must be installed if you use that provider, even though the CLI is otherwise optional for Claude in Microsoft Foundry.

In PHP, one Composer command installs Anthropic's SDK along with Guzzle at the `^7` constraint:

```bash
composer require "anthropic-ai/sdk" "guzzlehttp/guzzle:^7"
```